**Briefing: Seeds and Reproducibility in the algorithmic-art Skill**

*Subject.* The algorithmic-art skill in the anthropics/skills GitHub repository instructs Claude on producing generative art in p5.js. A seed is the number that initializes the artwork's randomness, and the skill builds a set of controls around it.

*Required seed navigation.* The artifact shows the current seed number. "Previous" and "Next" buttons cycle through seeds, a "Random" button picks one at random, and an input field jumps to a specific seed. When a user requests it, 100 variations are generated, using seeds 1-100.

*Status in the template.* The Seed block of the sidebar is one of the FIXED parts of `templates/viewer.html`, the template file that Claude starts from, and it is included exactly as shown. Its jump-to-seed input comes with a Go button. The other fixed parts are the layout (header, sidebar, main canvas area), the Anthropic branding (UI colors, fonts, gradients) and the sidebar's Actions block.

*Link to quality.* Reproducibility is one of five craftsmanship criteria in the skill: a given seed must always produce identical output. The remaining four are Balance (complex but not visually noisy, ordered but not rigid), Color Harmony (considered palettes in place of random RGB values), Composition (hierarchy and flow kept even in randomness) and Performance (smooth execution, optimized for real time if animated).

*Intent.* Randomness is meant to stay under control. The skill says the aim is not random noise but "controlled chaos" refined through deep expertise. It tells Claude to tune every parameter carefully, to give every pattern a purpose, and to make the algorithm feel like the result of countless iterations by a master generative artist.